The lead developer of a tutoring app wants Anthropic's servers to keep track of each student's conversation. He worries that switching over will force him to rewrite the code that parses Claude's replies.

The beta Messages API of the Claude API calls server-held conversation state a Thread, and describes it with `BetaMessageThreadParam`. That type takes one of two forms:

```
BetaMessageThreadParam = BetaThreadCreateParams or BetaThreadContinueParams
```

The create form asks the server to start holding the conversation's state. The continue form resumes from an earlier response. On his parsing concern, the reference says plainly: "The response shape is unchanged." The changes are on the request side, where he picks the create or continue variant, and the code that reads responses from `POST /v1/messages` sees the same structure as before.